Two kinds of Entra Conditional Access policy affect whether Claude Desktop on 3P should be allowed to sign in through the browser when the operating system's broker fails. Under a token protection requirement, the fallback should stay disabled. Under a compliant-device or managed-device requirement, the device's default browser has to be integrated with device identity, because the policies are enforced on browser sign-ins as well. Both checks come before adding `browserFallback` to `inferenceGatewayOidc` or `inferenceIdpOidc` in version 19.28495.1 or later.